The founder of a small accounting software company wants to know where two rivals appear in AI assistant answers and his product doesn't. An investor has also asked what share of the market those answers imply. The `ai-visibility-competitor-gap` skill, included in the AI Visibility - Automations.app plugin in the Claude marketplace, handles the first question and is described as not fabricating the second. The plugin's listing reads: "Compare named competitors on the same prompt panel and identify evidenced gaps without inventing market share." A prompt panel is the set of prompts used for the comparison, and here every named competitor is measured against the same one. The gaps that the skill identifies are those backed by evidence. The founder names his two rivals for the comparison, and he should not expect a made-up market share figure for the investor.